The error handler in a home-brewing recipe coach shows one message for every failed Claude call. Its developer wants a separate branch for the case where the cloud service holding the company's encryption key is out of reach, and needs something exact to match on.

The Messages API on Claude Platform provides it: a 503 error with the code `cmek_key_unreachable`. CMEK stands for customer-managed key, a key in AWS KMS, Google Cloud KMS, or Azure Key Vault that Anthropic uses to encrypt a workspace's data (offered through Enterprise Frontier Safeguards, in beta, or Enterprise Data Controls). The code means the key management service can't be reached, and a request that receives it can be retried, so the branch should keep the request and resend it.

The error may lag the outage, because requests can keep succeeding for up to an hour first. Restoring access to the service resolves it.